Nine tools are named on a Claude marketplace page for regulated software lifecycle data. Four have names beginning with `get_`: `get_kql_filter_context`, `get_item_records`, `get_items_change_history`, and `get_project_settings`. Two begin with `find_`: `find_projects` and `find_versions`. The remaining three are `list_configuration_items`, `resolve_references`, and `hybrid_search_items`. All nine belong to the listing for Ketryx on claude.com.